**Q:** Creating an agent in Claude Managed Agents fails with a message ending `not a country the search provider supports`. My country code is a real two-letter uppercase ISO code. What else is being checked?

**A:** Validation of the web tools includes provider-dependent checks, and they run at the same time as the format rules. Three things can be rejected this way: a `user_location.country` that the search provider doesn't support (your case), a `timezone` that isn't a valid IANA name, and a domain that Anthropic's crawler may not access. A correctly formed ISO 3166-1 code can still be unsupported. `country` is optional, so you can drop it as long as `user_location` keeps at least one of `city`, `region` or `timezone`:

```json
"user_location": { "type": "approximate", "timezone": "America/Los_Angeles" }
```